A person who starts a conversation at a desk and wants to continue it on the go can do so after signing in, because conversations, projects, memory and preferences carry over to all of their devices. No particular plan is needed to get the apps, since Free, Pro, Max, Ultra, Team and Enterprise users all have access. This cross-device experience is provided by the Claude apps for web, desktop and mobile.